An IT administrator at an advertising agency keeps a spreadsheet of every add-on the staff connect to their assistants. An account director has asked to use one that checks how clients' brands appear in AI answers, and the administrator needs to record exactly which actions it brings with it.

That add-on is Peec AI, a plugin in the Claude marketplace for analyzing a brand's visibility across LLMs (large language models). Its listing shows eight tools, the named actions that the plugin provides:

- `list_projects`
- `list_brands`
- `list_prompts`
- `list_topics`
- `list_tags`
- `get_brand_report`
- `get_domain_report`
- `get_url_report`

The administrator can copy these eight names into the spreadsheet exactly as written. They appear under the "Tools" heading on the Peec AI page at https://claude.com/marketplace/plugins/peec-ai.